At least twelve months is how long the MCP specification keeps the sampling types that protocol version 2026-07-28 deprecated through SEP-2577. Developers of Model Context Protocol clients and servers can consult the deprecated features registry for their status. Among the affected types are the result a client returns for `sampling/createMessage` (`CreateMessageResult`), a server's model selection preferences (`ModelPreferences`) and the individual hints within those preferences (`ModelHint`).